Prefixes such as `github_` and `slack_` on tool names are a form of namespacing that suits the tool search tool in the Claude API. Claude uses that tool to search a catalog and load the definitions that match. When every tool for a service or resource starts with the same prefix, one search matches the entire group. The prefixes need to be applied consistently for this to work.